**Q: If I want Claude Code to produce an artifact page, I assume I don't have to set up a data pipeline or host anything first. Is that right?**

That's right. An artifact is a live, shareable web page of a session's work, and Claude Code builds it from the full context of that session. The context includes your codebase, your connectors and the conversation itself. Anthropic's June 2026 announcement says that you don't need to wire up data sources or stand up infrastructure. You ask for a page, and Claude Code builds it from what already exists.